`pause_after_compaction`, combined with a counter in application code, provides a way to bound long tasks on the Claude Messages API. The option belongs to threshold compaction (beta `compact-2026-01-12`) and makes the API stop after generating a summary of older context; it defaults to `false`. Counting those pauses gives an estimate of cumulative usage. This helps on tasks with many tool-use iterations, where total token consumption can grow significantly, because the client can conclude the work gracefully once a total token budget is reached.